# FAQ: Moving Files In and Out of Claude Platform with cURL

These answers cover the `/v1/files` endpoints as they are used over raw HTTP alongside Claude Managed Agents, where a session is a run of an agent.

**How do I send up a file from my machine?**
Issue a `POST` and name the local path with `-F`:

```bash
curl -X POST https://api.anthropic.com/v1/files \
  -H "x-api-key: $ANTHROPIC_API_KEY" \
  -H "anthropic-version: 2026-10-21" \
  -F "file=@path/to/file.txt"
```

**Is there a separate path for listing?**
No. A `GET` on the same path, with the session ID in the `scope_id` query parameter, lists one session's files. Unlike the upload above, this call includes the Managed Agents beta header:

```bash
curl "https://api.anthropic.com/v1/files?scope_id=$SESSION_ID" \
  -H "x-api-key: $ANTHROPIC_API_KEY" \
  -H "anthropic-version: 2026-10-21" \
  -H "anthropic-beta: managed-agents-2026-04-01"
```

**Which directory does the agent write to for this to work?**
The listing and download calls are for files that the agent wrote to `/mnt/session/outputs/` during the session.

**Can I fetch a file's contents with the session ID?**
The download URL is built from the file ID instead. It is a `GET` with two headers:

```bash
curl "https://api.anthropic.com/v1/files/$FILE_ID/content" \
  -H "x-api-key: $ANTHROPIC_API_KEY" \
  -H "anthropic-version: 2026-10-21" \
  -o downloaded_file.txt
```

**Why are the headers typed out each time?**
Session and agent calls (create, list, get, interrupt, delete) reuse a shell array, `"${HEADERS[@]}"`, holding `Content-Type: application/json`, `x-api-key`, `anthropic-version: 2026-10-21` and `anthropic-beta: managed-agents-2026-04-01`. The three file calls each use a shorter set. None sends `Content-Type: application/json`, and only the listing sends the beta header.